**How far does `vaults.update` reach? I read it as "edit the vault itself", but I want to be sure. Platform is Claude Models on Google Cloud (Anthropic managed).**

It goes further than the vault. This Google Cloud IAM permission authorizes four routes, and three of them act on the credentials the vault holds:

```
POST   /v1/vaults/{vault_id}
POST   /v1/vaults/{vault_id}/credentials
POST   /v1/vaults/{vault_id}/credentials/{credential_id}
DELETE /v1/vaults/{vault_id}/credentials/{credential_id}
```

Whoever holds it can therefore create, change and delete credentials. The last route often gets filed under `vaults.delete`, but that permission covers only `DELETE /v1/vaults/{vault_id}`. Archiving a credential falls outside `vaults.update`: `POST /v1/vaults/{vault_id}/credentials/{credential_id}/archive` needs `vaults.archive`. All three permissions are in `roles/claude.user` and `roles/claude.admin`, and none is in `roles/claude.viewer`.